**Which `networking` settings will a self-hosted Claude Managed Agents server accept on an environment variable credential? I'd rather get it right the first time.**

Two conditions apply to that field. Its type has to be `limited`, and each host in `allowed_hosts` has to appear on the server's own `egress.allowed_hostnames` list, which names the hosts that the egress gateway connects to. A credential for `api.github.com`, for instance, is accepted only if the server's list contains `api.github.com`.

Field names vary by SDK language. C# and Go use `Networking` and `AllowedHosts`, while Java and PHP spell the host list `allowedHosts`.

This is one of several rules that a self-hosted server adds for these credentials. A request that breaks any of them is refused with a `400` error, and the error names the field at fault.